The overlap probe and the extension trigger are the two exceptions to the usual down-or-right path of the model × effort cost walk, an eval-driven search across Claude model tiers and effort levels. The overlap probe is the only branch: after tier k fails and then passes, cells of tier k-1 projected under the incumbent cost (the cost of the current passing cell) may still be run. It sets the smaller model working hard against the smarter model barely trying. The extension trigger is the only upward move.